Cleanup code can ask a background test run to quit, but the run has to be listening. With async tools on the Claude Messages API, your application runs the slow work itself, so ending that work is also its job. Write each slow tool in Python so that it watches a shared event, takes its child processes down with it, and has its own time limit.

```python
def run_tests(package: str) -> str:
    if stop.wait(timeout=10):  # stand-in for the slow work
        raise RuntimeError("The test run was stopped.")
    ...
```

In Anthropic's loop that event is a `threading.Event` named `stop`. On exit, the `finally` block calls `stop.set()` and then `executor.shutdown(wait=False, cancel_futures=True)`.